**What is Pitch Agent on the Claude marketplace? I saw the name but have no idea what it covers.**

Pitch Agent is a plugin for Claude, listed on the Claude marketplace at claude.com/marketplace/plugins/pitch-agent. Its listing sums up the scope in one line: "Comps, precedents, LBO to a branded pitch deck, end to end". Comps are comparable company analyses, precedents are precedent transactions, and LBO stands for leveraged buyout. By the listing's account, then, the plugin starts from that analytical work and carries it through to a finished pitch deck with branding. The listing page has an "Add to Claude" link for adding the plugin.